`client.beta.sessions.retrieve(data.session_id)` is the follow-up call that a Python webhook handler makes for a `session.status_idled` event in Claude Managed Agents. It is needed because the webhook itself reports only an event type and resource IDs, never the session's state. The method sits in the SDK's beta namespace. Below, `event` is the verified event returned by `client.beta.webhooks.unwrap()`.

```python
data = event.data
match data.type:
    case "session.status_idled":
        session = client.beta.sessions.retrieve(data.session_id)
```